Claude Code learns how a project is structured by reading the repository directly, so writing out the architecture and the file layout for it duplicates what it can already see. The information worth writing down is whatever can't be found in the repo, such as a deploy process that lives in someone's head. Limit `CLAUDE.md` to that kind of content.